A hardware distributor, a services firm and a SaaS vendor negotiate from completely different playbooks (a team's standard contract positions), which is why the Commercial Counsel plugin treats the company's line of business as the most important thing to learn during setup. Users can answer by pasting a link, whether to their website, about page, Wikipedia article or latest 10-K, and Claude extracts what it needs. Alternatively, one sentence can state what is sold, to whom, and by which route: direct sales, channel, marketplace or subscription. The question opens Part 1, "The team" (2-3 minutes), of the `cold-start-interview` skill in Anthropic's `commercial-legal` plugin, anthropics/claude-for-legal.